**Q: Which endpoint updates an existing API key in the Claude API?**

Send a `POST` request to the key's own path. The Claude API beta reference lists the Update API Key endpoint as:

```
POST /v1/organizations/api_keys/{api_key_id}
```

Replace `{api_key_id}` with the ID of the key you want to change. The method matters, because a `GET` on the same path is the Retrieve API Key endpoint, which returns information about the key and never its secret value. Turning a key on or off has dedicated endpoints: add `/enable`, `/disable` or `/revoke` to the path above, and send each as a `POST`.